**Code execution sandbox on the Claude API: cores, memory, storage, Python version?**

The code execution tool runs Claude's code in an isolated container with 1 CPU, 5 GiB of RAM and 5 GiB of disk. The interpreter is Python 3.11, with data science libraries pre-installed, including pandas, numpy, scipy, scikit-learn and statsmodels. This container lives on Anthropic's infrastructure, since code execution is a server-side tool. Size your tasks against those numbers: memory and disk are 5 GiB each, and there is one CPU. The container is also fully sandboxed with no internet access, which means the pre-installed packages are the only ones available.